**I figured every special error from the RBAC "add member" call would be a 400, so that's the only status my handler inspects. Am I missing anything?**

Yes, one of them is a 403. The Claude API's Add RBAC Group Member endpoint, `POST /v1/organizations/rbac_groups/{rbac_group_id}/members`, can respond with HTTP status 403 and the error code `sandbox_egress_restricted`. You'll find that code as the value of `error.details.error_code` in the response body, the same place as the endpoint's two 400 codes. Extend your handler to read that field on 403 responses, and keep a path for the general HTTP errors, which any method can return. The endpoint is available to Claude Enterprise organizations only.